A conference organiser has a folder of edited session recordings on his laptop. He wants a script that uploads them to Zoom and then pulls the full list of videos to confirm that everything arrived. Two Zoom Video Management endpoints cover this, and the granular OAuth scopes reference in the partner-built Zoom plugin's oauth skill (anthropics/knowledge-work-plugins) gives the scope strings for both:

```
Upload file for video management
  video_mgmt:write:file
  video_mgmt:write:file:admin

List all videos
  video_mgmt:read:list_videos
  video_mgmt:read:list_videos:admin
```

The upload endpoint sits alone in the reference's "files" group, and its scope names a `file` rather than a video. "List all videos" appears in the Videos group, with its own `list_videos` scope, distinct from the scopes that list a channel's or a playlist's videos.